**Q: I recall that Claude Code hook JSON has "hooks" twice, once at the top and once inside each matcher entry. Am I remembering that properly?**

You are, going by the example in the `hooks-patterns.md` reference of the claude-automation-recommender skill (claude-code-setup plugin). The top-level `"hooks"` object is keyed by event name, `"Notification"` in that example. The event holds an array of entries. Each entry has a `"matcher"`, which filters by notification type, and its own `"hooks"` array of objects with `"type": "command"` and a `"command"` string. This is the first entry of the example:

```json
{
  "hooks": {
    "Notification": [
      {
        "matcher": "permission_prompt",
        "hooks": [
          {
            "type": "command",
            "command": "afplay /System/Library/Sounds/Ping.aiff"
          }
        ]
      }
    ]
  }
}
```

Hook configurations go in `.claude/settings.json`.